A newsroom runs a dozen Lambda functions in one AWS account, each under its own IAM role. Only the headline suggester should be able to call Claude, and the developer needs a way to single it out.

A federation rule does this. In Workload Identity Federation (WIF), a workload exchanges a token from the AWS STS `GetWebIdentityToken` API to authenticate to the Claude API, and the rule states which tokens match. For STS tokens it matches two things. One is the audience passed to `GetWebIdentityToken`, such as `https://api.anthropic.com`. The other is the calling role's ARN, carried in the token's `sub` claim in the form `arn:aws:iam::<account>:role/<role-name>`.

Both go in the rule's `match` object:

```json
"match": {
  "subject_prefix": "arn:aws:iam::123456789012:role/headline-suggester",
  "audience": "https://api.anthropic.com"
}
```

The function then passes that same audience when it requests its token.